Sam, a sales coordinator with no law degree, tries to add a community contract helper to Claude and is stopped. He looks for a way to override the block and cannot find one.

He has met the allowlist in `legal-builder-hub`, the plugin in Anthropic's Claude for Legal repository that handles discovery and installation of community skills. The allowlist is a source gate, and it covers four things: registries, publishers, connectors and licenses. It is restrictive by default. A permissive mode exists, but someone has to choose it explicitly.

The missing override is deliberate. The README states that a non-lawyer gets routed to their attorney contact, not an "install anyway" button. It also notes why caution applies: nobody certifies community skills, and they run with access to matter files, the practice profile and research connectors. Sam's next step is his attorney contact.